**Q: I have a weather lookup function and want Claude to be able to use it. How do I tell the Claude API that it exists and what arguments it takes?**

Describe it as a user-defined client tool, a tool your application runs, and pass it in the `tools` parameter of `client.messages.create`. The object has three fields: `name`, `description` and `input_schema`. In Python:

```python
tools = [
    {
        "name": "get_weather",
        "description": "Get the current weather for a given location.",
        "input_schema": {
            "type": "object",
            "properties": {
                "location": {
                    "type": "string",
                    "description": "City and state, e.g. San Francisco, CA",
                }
            },
            "required": ["location"],
        },
    }
]
```

The schema lists each argument under `properties` and names mandatory ones in `required`. Claude uses the tool's description, along with the user's request, to decide when to call it. The function body stays in your code.